An empty list is falsy in Python, so a truthiness check in a streaming accumulator would skip a field that arrives as `[]`. The contributor guide of anthropics/anthropic-sdk-python (CLAUDE.md) says that such a field still overwrites the snapshot's value, since presence is what counts, and asks for an `is not None` guard. The mistake is listed as "Merging a delta that replaces". It concerns fields on `message_delta`, and replacement is also the behavior of `signature_delta`.